**The authorization server in MCP**

The authorization server is the component in Model Context Protocol (MCP) authorization that interacts with the user, if that is necessary, and issues access tokens for use at the MCP server. It may be hosted together with the resource server (the protected MCP server) or run as a separate entity. Version 2026-07-28 of the MCP authorization specification leaves its implementation details out of scope.